The jq filter `.earlier_results[]?, .result` prints every turn's answer from the JSON output of a non-interactive Claude Code run (`claude -p`): first the earlier answers, then the last turn's text. It is useful when background work starts another turn, since `result` holds only the last turn. The `earlier_results` array requires Claude Code v2.1.353 or later.

```bash
claude -p "Run the test suite in the background and report the result" \
  --allowedTools "Bash" \
  --output-format json \
 | jq -r '.earlier_results[]?, .result'
```